A market-research firm has an agent that compiles weekly competitor digests, and it runs on Claude Managed Agents. A teammate who recently upgraded the firm's survey tagger hands over the checklist that they used: replace the model ID with `claude-opus-5-6`, review thinking, review tool choice, remove sampling parameters.

That checklist was written for a different kind of code. The survey tagger calls the Messages API, and the Claude Opus 5.6 migration steps it followed cover Messages API code only. They don't cover Claude Managed Agents. Managed Agents has its own steps for moving an agent to a new model, and those are the ones to follow for the digest agent. A developer with both kinds of workload should sort them first: Messages API callers take the Claude Opus 5.6 migration steps, and each managed agent takes the Managed Agents steps.